**Main use cases for the Jotform connector in Claude?**

Jotform's marketplace listing sorts them into three groups. The first is creating forms with natural language, as in "Create a language proficiency quiz with 20 multiple-choice questions and automatic scoring." The second is editing forms that already exist, such as adding fields to a job application form. The third is reviewing and analyzing submissions, illustrated by the request "Summarize the latest customer feedback responses and identify the most common feature requests." All three are done through conversation inside Claude.